# Troubleshooting: the bill did not move as expected after a Claude model upgrade

These entries cover cost surprises after switching models on the Claude API. Benchmark figures come from Anthropic's coding measurements on 478 SWE-bench Pro problems, with each model at its shipped defaults. A cache read is repeated prompt content billed from the prompt cache rather than as fresh input.

**Symptom: costs rose after moving from Claude Opus 4.8 to Claude Opus 5.**
This matches what Anthropic measured. Opus 5 cost 21% more per solved task than Opus 4.8, and in exchange it solved 12 more points of tasks. Check whether your success rate improved, then decide if the gain justifies the spend.

**Symptom: token counts went up after moving from Claude Sonnet 4.6 to Claude Sonnet 5.**
Sonnet 5 used more tokens per task in these runs. Its per-token price is lower by enough to more than cover the difference, which is where its saving came from. Compare dollars per solved task rather than token totals.

**Symptom: moving from Claude Sonnet 5 to Claude Sonnet 5.5 saved little.**
Look at how much of your input is billed as cache reads. The two models share every price except that one, where Sonnet 5.5 charges half. Its cache reads are $0.10 USD per million tokens, reduced from $0.20 USD at launch. A workload with no cache reads gets no price reduction from this switch, so turn on prompt caching.

**Symptom: savings on Claude Opus 5.5 or Claude Fable 5.1 are smaller than hoped.**
The same check applies. Opus 5.5 has lower token prices than Claude Opus 5, and the largest reduction is on cache reads. For Fable 5.1, the lower cache-read price accounted for most of the measured saving. Cache-read prices differ by model, so use the figure for the model you are running.